`IZoomVideoSDKDelegate`, the session callback interface of the Zoom Video SDK for Linux, has three media status callbacks that pair a helper with a user list. `onUserVideoStatusChanged` takes the video helper, while `onUserAudioStatusChanged` and `onUserActiveAudioChanged` take the audio helper. Its share callback, `onUserShareStatusChanged`, takes the share helper, one user and a share action. These declarations come from the partner-built Zoom plugin's API reference in anthropics/knowledge-work-plugins.

```cpp
virtual void onUserVideoStatusChanged(IZoomVideoSDKVideoHelper* pVideoHelper,
                                     IVideoSDKVector<IZoomVideoSDKUser*>* userList) = 0;
virtual void onUserAudioStatusChanged(IZoomVideoSDKAudioHelper* pAudioHelper,
                                     IVideoSDKVector<IZoomVideoSDKUser*>* userList) = 0;
virtual void onUserActiveAudioChanged(IZoomVideoSDKAudioHelper* pAudioHelper,
                                     IVideoSDKVector<IZoomVideoSDKUser*>* list) = 0;
virtual void onUserShareStatusChanged(IZoomVideoSDKShareHelper* pShareHelper,
                                     IZoomVideoSDKUser* pUser,
                                     IZoomVideoSDKShareAction* pShareAction) = 0;
```